Adding an API key does not cure every bare `Not found` 404 from Anthropic's Compliance API, because some requests expect another kind of credential. On Claude Platform on AWS, and likewise on Claude Models on Google Cloud (Anthropic managed), the platform's own credentials take the place of a key. Reading a flagged message has a separate requirement: in place of a key, the request must carry an access token for flagged messages.